**A weekly token total per tier for a single application**

An application that runs in its own workspace with its own API key can get a seven-day summary in one call: a line per service tier, each totaling the full week rather than individual days. The workspace ID and key ID go in as list filters, and the tier goes in as the grouping. In Python, the method is `client.beta.organization.analytics.usage.list`, from Claude Platform's Usage and Cost Analytics API, which is in beta.

```python
client = anthropic.Anthropic()

week = client.beta.organization.analytics.usage.list(
    starting_at="2026-09-01T00:00:00Z",
    ending_at="2026-09-08T00:00:00Z",
    workspace_ids=["wrkspc_01JwQvzr7rXLA5AGx3HKfFUJ"],
    api_key_ids=["apikey_01Rj2N8SVvo6BePZj99NhmiT"],
    group_by=["service_tier"],
)

for row in week:
    print(row.group.service_tier, row.usage.total_tokens)
```